# True or false: picking a Claude model by price

Four statements about model choice on the Claude API follow, with Python SDK examples.

**1. "With no special requirement, start from `claude-opus-5-6`."**
True. It is the default for most tasks:

```python
response = client.messages.create(
    model="claude-opus-5-6",
    max_tokens=16000,
    messages=[{"role": "user", "content": "Explain quantum computing"}],
)
```

**2. "`claude-haiku-5-5` is the cheapest of the three, so it should be the default."**
False. The premise is correct: at $0.10 input and $0.50 output per 1M tokens, it costs 1/40 of `claude-opus-5-6` and 1/20 of `claude-sonnet-5-6`. The conclusion is wrong, because the model is meant only for tasks that are simple and where speed is critical.

**3. "In a quick sentiment check, low effort is requested through `output_config`."**
True. The `effort` key sits inside that dictionary:

```python
simple_response = client.messages.create(
    model="claude-haiku-5-5",
    max_tokens=1024,
    output_config={"effort": "low"},
    messages=[{"role": "user", "content": "Classify this as positive or negative"}],
)
```

**4. "Moving to a cheaper model narrows the gap between input and output prices."**
False. The ratio is identical across these three models:

| Model | Input per 1M | Output per 1M | Ratio |
|---|---|---|---|
| `claude-opus-5-6` | $4.00 | $20.00 | 5× |
| `claude-sonnet-5-6` | $2.00 | $10.00 | 5× |
| `claude-haiku-5-5` | $0.10 | $0.50 | 5× |

On any of them, 1,000 generated tokens cost the same as 5,000 uncached prompt tokens.